**Which beta value do I need to automate Claude Tag domain entries, and who qualifies?**

*We'd like to script our Bundles' allow and block entries. I assumed any organization could turn this on by sending the right header.*

The header alone doesn't qualify you. Managing a Bundle's domain entries goes through the Claude Tag API, which is available to Claude Enterprise organizations only. The feature is in beta, and its beta header value is:

```
experimental-claude-tag-2026-10-21
```

If your organization is on Claude Enterprise, requests to the domain endpoints under `https://api.anthropic.com/v1/organizations/claude_tag/bundles/{bundle_id}` carry an Enterprise Admin API key along with the Claude Tag API headers.